An organization on a seat-based Claude Enterprise plan can apply one usage credit limit to everyone on Standard seats and a different one to everyone on Premium seats. Team plans do not have this option. The steps for an Owner or Primary Owner are: open "By group", click "..." beside the tier's limit, pick "Edit limit", choose either "Set dollar amount" with a value or "Unlimited", and confirm with "Set limit". The result is a seat-tier spend limit.